A youth football coach films matches on weekends and wants to send the clips to parents over WhatsApp. He also has older recordings that he would like converted to a newer format, and he wonders whether asking his AI agent for either task is the kind of request a video plugin is meant for.

Both requests match the description of contenta-video, a component of the VideoRecompress Studio plugin in the Claude marketplace, which works with VideoRecompress Studio on a Windows PC. Its listing describes contenta-video as being for use when a user asks to shrink videos, to convert them to H.265/HEVC, AV1 or VP9 (all video compression formats), or to prepare videos for WhatsApp. The component does this work with the `videorecompress` command-line tool. The coach can ask for the match clips to be prepared for WhatsApp and the old recordings converted to H.265/HEVC.